Two questions settle how a diff is labeled after an eval-based latency search on a Claude API workload. First, what status does the lever have in the options table, the search's list of levers examined? If it is not tried, the diff is tagged *proposed*. For the other three statuses (kept, dropped, can't tell), the second question is whether the change has met the eval yet. Before it has, the tag reads *quality not checked*; afterward it reads *measured*.